**Q: Toolchain requirements and link libraries for the Zoom Video SDK Linux sample project?**

The `CMakeLists.txt` for `ZoomVideoSDKBot`, the project in the Zoom plugin's Linux session-join example, requires CMake 3.14 and C++17. GLib is located through pkg-config as the module `glib-2.0`. The executable links against three things: the SDK library `videosdk`, the GLib libraries and `pthread`. The relevant lines are these:

```cmake
cmake_minimum_required(VERSION 3.14)
project(ZoomVideoSDKBot VERSION 1.0.0 LANGUAGES CXX)

set(CMAKE_CXX_STANDARD 17)
set(CMAKE_CXX_STANDARD_REQUIRED ON)

find_package(PkgConfig REQUIRED)
pkg_check_modules(GLIB REQUIRED glib-2.0)

target_link_libraries(${PROJECT_NAME}
    videosdk
    ${GLIB_LIBRARIES}
    pthread
)
```